Which Claude models can hand a declined request to another model without client code? The question comes up at a historical-reenactment society whose script assistant is due for an upgrade.

The feature is server-side fallback, in beta on the Claude API and on Claude Models on Google Cloud (Anthropic managed). It retries a request on another model after a safety classifier refuses it, and ten models support it:

- Fable: `claude-fable-5`, `claude-fable-5-1`, `claude-fable-5-2`
- Mythos: `claude-mythos-5-1`, `claude-mythos-5-2`
- Opus: `claude-opus-5`, `claude-opus-5-5`, `claude-opus-5-6`
- Sonnet: `claude-sonnet-5-5`, `claude-sonnet-5-6`

The society picks one of these IDs as the requested model. It then sends the beta header `server-side-fallback-2026-07-01` and includes the `fallbacks` field in each `beta/messages/create` request that should be retried after a refusal.